**Lab exercise: a first usage query with the Claude Platform Python SDK**

**Goal.** Print seven days of token totals for a single product.

**Setup.** Usage and costs for one product can be tracked apart from the rest of the organization when the product has its own workspace. Create one with a name that states its purpose, such as "Production - Customer Chatbot" or "Dev - Internal Tools", and note its ID, which starts with `wrkspc_`.

**Query.** The Usage and Cost Analytics API tracks consumption and cost by workspace. In Python the call lives under `client.beta`:

```python
import anthropic

client = anthropic.Anthropic()

rows = client.beta.organization.analytics.usage.list(
    starting_at="2026-09-01T00:00:00Z",
    ending_at="2026-09-08T00:00:00Z",
    time_bucket_width="1d",
    workspace_ids=["wrkspc_01JwQvzr7rXLA5AGx3HKfFUJ"],
    group_by=["workspace_id"],
)

for row in rows:
    print(f"{row.starting_at} {row.group.workspace_id}: {row.usage.total_tokens}")
```

Replace the sample ID with your own.

**What to notice.**

1. The dates span one week, and `time_bucket_width="1d"` splits it into days.
2. The filter is plural, `workspace_ids`, and takes a list even for one ID.
3. The grouping value is singular, `"workspace_id"`, and it also goes inside a list.
4. Each row nests its data. The workspace is at `row.group.workspace_id`, the token count is at `row.usage.total_tokens`, and the time is at `row.starting_at`.

**Extension.** Suppose the chatbot ran in the organization's default workspace before it received its own. That earlier traffic is reported under the default workspace's own ID, so put that ID in `workspace_ids` to see it. The totals will include anything else that ran in the default workspace during the same days.